The `pia-generation` skill in the `privacy-legal` plugin of Anthropic's `claude-for-legal` repository produces the internal Privacy Impact Assessment (PIA) for a feature, product or processing activity. It does not write a DPIA, the impact assessment prepared for a supervisory authority. The skill explains the boundary by describing such a DPIA as "a more formal document with specific regulatory requirements."